**Q: A colleague told me that `numeric` columns come back from the Amazon Redshift Data API as strings, not numbers. Is that true, and how do I tell each cell's type?**

Your colleague is right: `numeric` arrives under `stringValue`. Each cell in a result's `Records[]` is a single-key object, and the key gives the JSON type. The `redshift-api` skill reference in Anthropic's claude-tag-plugins repository maps them this way:

- `stringValue`: varchar, char, text, date, timestamp, numeric, super
- `longValue`: int2, int4, int8
- `doubleValue`: float4, float8
- `booleanValue`: bool
- `blobValue` (a base64 string): varbyte
- `isNull` (`true`): any NULL

A row with an integer, a string and a NULL looks like this:

```json
[{"longValue": 42}, {"stringValue": "foo"}, {"isNull": true}]
```